A biotech project lead is handed a report on computer-designed small proteins. One candidate is flagged as lying beyond anything seen in approved drugs, and she wonders whether to drop it.

The back-tests page of Binder Gauntlet (`binder-gauntlet/backtests.md` in Anthropic's anthropics/life-sciences GitHub repository) was written for this kind of reading. It lists computed developability descriptor ranges, covering charge, hydrophobicity, chemical liabilities and size, for 24 public reference proteins, 16 of them marketed or clinical-stage, so that a de novo miniprotein dossier can be compared against them.

Its guidance is that "outside" is a prompt to look, not a verdict. On several rows, outside is the favourable side: less hydrophobic surface, or fewer liabilities. It also warns that sixteen survivors validate no threshold. She should therefore check which descriptor is out of range and in which direction before deciding anything about the candidate.